# Which organization's controls cover the data? A settings audit for Linked billing

An audit of Linked billing starts from one structural fact: the feature moves the bill and leaves the execution where it was. Linked billing is a beta feature of Claude Platform OAuth that lets a customer pay, through its own Claude organization, for Claude API usage in another company's product. The company that registered the OAuth app is the operator, and each customer-paid request still runs inside the operator's organization.

**Controls taken from the operator.** The operator's rate limits, usage tier, model access, and service tier govern the request. So do the operator's data retention and encryption keys.

**Controls not taken from the customer.** Four settings on the paying organization have no effect on these requests:

- Zero data retention (ZDR)
- Business associate agreement (BAA)
- Customer-managed encryption keys (CMEK)
- IP allowlist

A customer may assume that paying for a request brings these protections along, and that assumption is wrong. For this reason, an operator must not offer Linked billing to any customer that needs HIPAA, FERPA, or customer-managed encryption key coverage for the usage in question.

**Who explains this to the customer.** The operator does. In the customer's Claude Console, Anthropic supplies the approval page and the Linked platforms page, and nothing more for this feature. Any other question about the app, including questions about Claude usage charged to the customer, is the operator's to answer. The audit should confirm that customers have been told how to contact the operator.